# Design note: trimming a refused Claude Tag request

An internal tool that edits Bundles through the Claude Tag API (beta, Claude Enterprise organizations only) can offer a "remove and resend" action. This note sets out what the tool should show for four error codes where removing something is a valid fix.

**Removal is the fix.**

* `plugin_limit_exceeded` (`400`): the request adds a plugin while `plugin_ids` holds over 200 distinct IDs. The tool asks the administrator to bring the count to 200 or fewer.
* `credential_host_not_allowed` (`400`): `allowed_hosts` or `auth.token_endpoint` includes a host that is off limits to every credential, such as one of Anthropic's own. The tool offers to drop the host.

**Removal is one of two fixes.**

* `credential_host_in_use` (`409`): the request's `allowed_hosts` covers a host that a read-only credential in the same Bundle covers as well. The tool displays `error.details.credential_id`, since the alternative to dropping the host is removing it from that credential in claude.ai.
* `credential_host_restricted` (`400`) on a credential request: a domain entry, described in the message as a network rule, blocks a host in `allowed_hosts` or the `auth.token_endpoint`, or holds requests to it for approval. Dropping the host suits a credential that doesn't need it. Otherwise the entry has to be found and changed, and only if lifting the block is safe wherever its Bundle applies.

For that last code, the tool must not limit its search to the Bundle being edited. The entry can belong to any Bundle, even one attached elsewhere. The tool must also not filter out partial blocks, because an entry that blocks only some methods or paths still counts.